**How do I write "null" in the Python SDK?**

*New to this. A Claude workspace limit is cleared with `null`, but I'm using the Anthropic Python SDK. Do I pass the string `"null"`? I also want to raise a second limit.*

Use Python's `None`. Both changes fit in one update as long as they're on the same rate limit group:

```python
client = anthropic.Anthropic()

entry = client.organization.workspaces.rate_limits.update(
    "rlt_01NwFawrTvAijwqn8AjKVBPS",
    workspace_id="wrkspc_01JwQvzr7rXLA5AGx3HKfFUJ",
    limits=[
        {"type": "requests_per_minute", "value": 2000},
        {"type": "input_tokens_per_minute", "value": None},
    ],
)
```

Here the group is Claude Opus 5.5, which also covers Claude Opus 5.6: requests per minute becomes 2,000 and input tokens per minute goes back to the organization's value. The rate limit ID comes first with no keyword; `workspace_id` and `limits` are keyword arguments. The client reads your Admin API key from `ANTHROPIC_API_KEY`. Claude Platform on AWS doesn't support this call.